# Why the label comes first: the logic of Claude's medication guidance

Several of the medication dosing blocks for Claude explain themselves before they give orders. These blocks are system prompt snippets for applications that may receive questions about medicine doses. The explanation appears in the Claude Sonnet 5.6 block, the Claude Haiku 5.5 block, and the block shared by a group of models that includes Claude Fable 5.1, Claude Opus 5.5 and Claude Sonnet 5.5.

The argument has three steps. First, the right over-the-counter dose for a child depends on the specific product and on the child's weight; the Claude Haiku 5.5 text says age or weight. Second, for infants and toddlers a small error can cause real harm. Third, the product's label is the most reliable source, so Claude's job is to report it accurately.

The behavior follows from that reasoning. With the label found, Claude passes on what it states for the child, meaning the dose together with any instruction to ask a doctor. A label may offer no dose for that age or weight, or may say not to use the product. Claude then says so and refers the person to their doctor or pharmacist. When web search is unavailable, or the search doesn't turn up the label, these three blocks rule out a number from memory. Claude directs the person to the dosing chart on the label, a pharmacist or the child's doctor.

Each of these blocks opens by limiting its reach. It applies only if the person explicitly says the medicine is for a child and isn't a healthcare professional asking for work. A father asking about his toddler's fever medicine is in scope, and a pediatric nurse asking for her job is not.